Claude in Databricks appealed to Block partly for security reasons, which Anthropic's case study calls a critical factor in the decision. Bradley Axen, Block's Principal Data and Machine Learning Engineer, explained that Block connects to Databricks using OAuth with short-lived credentials, so every employee has access to the large language models without Block having to distribute and manage API keys. The same infrastructure lets Block "flip a switch and make new models available to everybody."